A setup script that runs twice against the same Claude Tag Bundle won't end up with two copies of a credential or two copies of a domain entry. On the second run, the Claude Tag API adds nothing and responds with `409`. The error name tells you which resource was already present: `credential_already_exists` for a credential and `domain_already_exists` for a domain entry. This API is a beta limited to Claude Enterprise organizations.